**Strict and flexible report templates compared**

The skill-creator skill in Anthropic's anthropics/financial-services repository has a reference file, output-patterns.md, that describes a Template Pattern: a skill provides a template for its output format, as strict or as loose as the skill needs. Two sample report templates show the range.

The strict sample is for requirements such as API responses or data formats:

```markdown
## Report structure

ALWAYS use this exact template structure:

# [Analysis Title]

## Executive summary
[One-paragraph overview of key findings]

## Key findings
- Finding 1 with supporting data
- Finding 2 with supporting data
- Finding 3 with supporting data

## Recommendations
1. Specific actionable recommendation
2. Specific actionable recommendation
```

The flexible sample is for cases where adaptation is useful:

```markdown
## Report structure

Here is a sensible default format, but use your best judgment:

# [Analysis Title]

## Executive summary
[Overview]

## Key findings
[Adapt sections based on what you discover]

## Recommendations
[Tailor to the specific context]

Adjust sections as needed for the specific analysis type.
```

Side by side, the headings are identical. Each sample has an analysis title followed by Executive summary, Key findings and Recommendations, in that order. What changes is how much deviation the wording permits.

In the strict version, the opening line demands the exact structure, and every section's contents are spelled out. The summary is one paragraph, the findings are bullets that carry supporting data, and the recommendations are numbered, specific and actionable.

In the flexible version, the opening line calls the format a default and invites judgment. Its placeholders ask for adaptation to what is discovered and to the context, and its last line allows sections to be adjusted for the type of analysis.